**How Claude's sensitivity label blocking matches labels**

Sensitivity label blocking, in beta for Claude Enterprise plans, compares an organization's list of blocked Microsoft Purview labels with the label Microsoft reports, or with the label stored in the document or email attachment. Content may therefore go unblocked when it is unlabeled, when it is mislabeled, or when Microsoft hasn't recorded its label yet. Microsoft records labels on its own schedule, and that includes labels coming from auto-labeling policies and library defaults. Until the label is recorded, Claude can read the content.